**Attaching a note to a new Claude API service account**

Up to 2000 characters of free text can accompany a service account when it is created in a Claude API organization. This gives room to explain the account in ordinary words, which its name cannot do, being a slug limited to lowercase letters, digits and hyphens. The text is optional and may be sent as null. On the beta endpoint `POST /v1/organizations/service_accounts`, the body parameter that carries it is `description`:

```json
{
  "name": "ci-deploy-bot",
  "description": null
}
```